A studio that makes a narrative video game plans to generate character dialogue with Claude Opus 5.6 on Amazon Bedrock. While setting up, the lead engineer asks whether prompts and replies are kept after each call, or vanish once the response arrives.

By default they are kept. Claude Opus 5.6 is one of the models Anthropic classes as Covered Models, and those require 30-day data retention unless the customer qualifies for zero data retention. Until Anthropic or AWS has confirmed that the studio's account can use Claude Opus 5.6 with zero data retention, the model runs only in a Bedrock data retention mode that stores prompts and responses. The mode `aws_review` is one example.

So the engineer should plan on 30-day retention and run the model in a retaining mode. A customer who needs zero data retention finds out whether it qualifies by asking its account team.